An 80,000-token prompt and a 120,000-token prompt sent to the same Claude model can be billed at different rates. The shorter one pays $0.10 per million tokens for base input, $0.125 for 5-minute cache writes, $0.20 for 1-hour writes, $0.01 for cache hits and $0.50 for output. The longer one pays $0.50, $0.625, $1, $0.05 and $2.50, five times as much. The dividing line is 100,000 prompt tokens, and the model is Claude Haiku 5.5.